Before approving an update to his team's Zoom diagnostics page, an IT lead named Darnell asks two questions. Can he rely on the published list of supported browsers? And does it matter that the team tells the page at runtime where to load the library's files from?

Both questions match compatibility risks that the partner-built Zoom plugin, in Anthropic's knowledge-work-plugins repository, records for the Zoom Probe SDK. The first is "Browser support table age vs current browser versions": the table may be older than the browsers now in use. The second is "Runtime JS/WASM URL override mismatches", meaning that overridden addresses for the JavaScript and WebAssembly (WASM) files may not match up. The plugin's safe upgrade checklist has related steps. It says to validate all renderer targets in your browser matrix, and to pin JS/WASM assets to the same Probe SDK release.